Before letting any automated tool edit her team's web application, a front-end lead has one question: which conventions will it apply? Her team writes React components, and a tool with different habits would create more review work than it saves.

The Claude plugin marketplace listing for Code Simplifier, an autonomous agent that simplifies and refines code while preserving its functionality, answers this by naming standards. It says the agent follows established coding standards, including these three:

- ES modules, JavaScript's standard system for importing and exporting code between files
- Function declarations with explicit returns
- React best practices

The listing introduces these with the word "including," so they are named examples and may not be the complete set. The lead can compare the three against her team's style guide to judge how closely the agent's edits would match the code her team already writes.